**Q: I was sending a video from the Claude app on my phone to a connected app, and it failed partway. Should I just hit send again?**

Look in the connected app first. With file transfers through connectors (in beta), a file may have arrived even when the send failed or you stopped it, so check before you try again.

If the trouble is that the file doesn't finish uploading from your phone, keep Claude open on your screen until the upload completes, and don't let the screen turn off during that time.